The `amount` field of a `SpendLimit` object, in the Claude platform's organization API, gives the size of a spend cap. It is a non-negative integer written as a decimal string and counted in the minor unit of the limit's `currency`, which for USD means cents.

```json
{ "amount": "50000", "currency": "USD" }
```

This fragment describes a limit of $500.00. The field can also be `null`, meaning that no numeric cap is configured at that scope; whether some limit still applies is shown by the effective report.